**Alternative bases for `detect-breaking-changes`**

`detect-breaking-changes`, the CI job that checks generated tests from a base against a contributor's branch, normally uses the `breaking-change-baseline` tag or `main`. The CLAUDE.md guide in Anthropic's anthropic-sdk-rust repository lists two other cases. Where a repository also keeps a separate branch for the next release, a branch with commits of its own uses the commit where it left that branch, so a break already present there doesn't fail it. If one of the branch's own commits has a `breaking-change-baseline-<name>` tag, that commit is the base.